Setting `config: {type: "self_hosted"}` on a Claude Managed Agents (beta) environment moves tool execution into your own infrastructure. Only the tools move. The agent loop stays on Anthropic's side, while `bash`, file operations and code run in a container that you control, connected through an outbound-polling worker. In the TypeScript SDK:

```ts
const env = await client.beta.environments.create({
  name: "my_env",
  config: { type: "self_hosted" },
});
```

The `networking` block has no role in such an environment, and resource mounting and memory stores work differently than in the cloud.